**Will my Go fields show up as `A` and `B` of type number?**

*That's my guess for this struct in the Claude Go SDK's tool runner:*

```go
type CalculateSumInput struct {
	A int `json:"a" jsonschema:"required,description=First number"`
	B int `json:"b" jsonschema:"required,description=Second number"`
}
```

Both guesses are off. The tool runner (beta) generates the schema from the struct's tags, so the properties are named `a` and `b` after the `json` tags, and the `int` fields become `"type": "integer"`. Each description carries over, both names land in `required`, and the whole `input_schema` has `"type": "object"`:

```json
{
  "type": "object",
  "properties": {
    "a": { "type": "integer", "description": "First number" },
    "b": { "type": "integer", "description": "Second number" }
  },
  "required": ["a", "b"]
}
```